**Tool calls in a refused or schema-failed response: run them?**

*Resumable Messages beta, Claude API. No `available` token, but the response has tool calls in it. I've seen `refusal` and want to cover `schema_enforcement_failed` too.*

Run them in neither case. When `stop_details.resumption` offers no `available` token, `stop_reason` decides what to do:

- **`refusal`:** leave the response's tool calls unexecuted. At a refusal, the resumption type can be `available_on_other_model`, and refusals have their own fallback handling, in which another model takes over the turn.
- **`schema_enforcement_failed`:** this one is rare. Throw the whole response away, and skip its tool calls too.

Check `stop_reason` before your code executes any tool.